Existing applicants were the people Anthropic invited to its second London event on 20 May 2026, a choice it attributed to the demand for attending Code with Claude in person. Going in person cost nothing, but there was only limited space. These were the terms of attendance for Code with Claude London: Extended.